Rankings, keywords, backlinks and competitor data held in Ahrefs, Semrush, Serpstat or SE Ranking can be brought into Claude via Windsor.ai, as can Bing Webmaster Tools search performance and PageSpeed Insights data. In the Claude marketplace plugin Windsor.ai for Web Analytics, reading these SEO and webmaster sources is the task of the skill called `seo-tools`.